**Keeping original tool names on MCP servers created through the SDK**

Suppose you create an MCP server called `inventory` through the SDK, and it offers a tool called `lookup`. Claude Code's naming pattern, `mcp__<server>__` followed by the tool name, would turn that into `mcp__inventory__lookup`. If you want the tool to appear simply as `lookup`, the prefix can be dropped by giving the environment variable `CLAUDE_AGENT_SDK_MCP_NO_PREFIX` the value `1`. This option concerns servers that the SDK creates, and it works only when you are using the SDK.